A helpdesk-software company has two new clients that will apply to Anthropic directly. One is a furniture maker with no record on file yet. The other is an agency that passes Claude on to its own clients. The developer, working in PHP, needs to know what to create.

On Claude Platform, an applicant for Enterprise Frontier Safeguards (EFS) needs a user profile. Because the furniture maker has none, the developer creates one with the access type set to `application`. The name depends on the tool: `access_type` in general, `accessType` in PHP and Java, `AccessType` in C# and Go, and `--access-type` in the CLI. The agency is handled differently, because a customer who serves Claude to their own customers gets two user profiles. A client that already has a user profile doesn't need a new one at this step.